**pdf-lib**

pdf-lib is a JavaScript library released under the MIT License. The pdf skill reference of the research agent in Anthropic's claude-agent-sdk-demos repository, a file titled "PDF Processing Advanced Reference", lists it under JavaScript libraries and describes it as "a powerful JavaScript library for creating and modifying PDF documents in any JavaScript environment." Two examples follow that description: one loads and changes an existing PDF, and the other builds an invoice PDF from scratch.